**I'm new to fine-tuning and have no idea which model or settings to start with. How much does the Adaption plugin for Claude help there?**

It helps with both choices. Through the Adaption plugin, which connects Claude to your Adaption account, you can browse the base models available for fine-tuning, meaning the starting models that get trained further on your data. You can also get recommended hyperparameters, which are the training settings, for a particular dataset. Once you have a model and settings, you can have Claude launch an AutoScientist training run, the kind of run the plugin starts on Adaption, and monitor its progress from the same conversation.